Tomás maintains a reporting job that joins Claude usage to the staff directory by email. It ran well until he asked for per-team totals, and then it crashed while reading an email address from an empty value.

His job calls the Claude API's beta List User Activity endpoint, `GET /v1/organizations/analytics/users` (Claude Enterprise plan, API key with the `read:analytics` scope). On a per-user row, the `user` object identifies the person with three fields: `type`, which is always `"user"`; `id`, a tagged identifier such as `user_...`; and `email_address`.

```json
"user": {
  "type": "user",
  "id": "user_...",
  "email_address": "dana@example.com"
}
```

On rows aggregated across users, such as those produced by `group_by[]=rbac_group_id`, `user` is null. Tomás should check for null before reading `user.email_address`, and run the directory join only on per-user rows.